Findings are the output of risk detection, the feature of self-hosted Claude Managed Agents in which Claude Haiku 5.5 reviews agent sessions. Every finding has three parts: what the agent did, the evidence, and a recommended fix. The checks cover a number of risk categories, among them data exfiltration, credential misuse, prompt injection, and sandbox escape. Those four are examples of what is checked and are not the complete list.